RE2 regular expressions are the syntax of `path_patterns` in a Claude Tag domain entry, a Bundle's allow or block rule. Each is compared with the decoded request path, minus the query string, and can match anywhere in it. Thus `/docs` matches `/docs`, `/docs-old` and `/private/docs/plan`. Start with `^` to match from the beginning, as in this `POST /domains` body for the Claude Tag API (beta, Claude Enterprise only):

```json
{
  "match": {"hosts": ["example.com"], "path_patterns": ["^/docs/"]},
  "action": {"type": "allow"}
}
```

It covers paths under `/docs/` but not `/docs` itself.